# What to store for each linked customer in Claude Platform OAuth

A back end that bills customers through Claude Platform OAuth (beta; it might not suit production use) receives a small set of fields from the token endpoint. For a `billing:attribution` connection, this table suggests how to treat each one.

| Field | Arrives on | Handling |
| --- | --- | --- |
| `connection_id`, such as `ocon_01HV9Z` | `authorization_code` grant only | Write it at the code exchange, because a refresh response omits it. |
| `access_token` | Both grants | Overwrite each time. |
| `expires_in` | Both grants | Seconds, `3600` at most. Convert it to an expiry time. |
| `token_type` | Both grants | The value is `Bearer`. |
| `scope` | Both grants | Always `workspace:inference`, so it does not record what you requested. |
| `refresh_token`, `refresh_token_expires_in` | When a refresh token is issued | Allow both to be missing. |

**Why key the access token by customer.** The token authenticates as your app's operator service account, inside the app's default workspace (`connection_token_workspace_id` in the API). The identity is your app's, but the bill is not: a call to `/v1/messages` or `/v1/chat/completions` with the token is charged to the customer of that connection. The token is valid on a limited list of endpoints, and all others refuse it.

**Why keep the IDs.** The revocation endpoint, `https://auth.claude.com/v1/oauth/revoke`, takes client authentication and exactly one target. An `ocon_` ID in `connection_id` ends a single connection. A `uprof_` ID in `user_profile_id` ends every connection your app holds on that user profile. A `token` value ends the connection the access or refresh token belongs to, along with its tokens, except that an access token approved under the deprecated `org:billing_attribution` scope ends only itself. `token_type_hint` is accepted and ignored, so it needs no column.